An entire file passed as one string argument is the kind of input that stalls a Claude API stream under default buffering. The definition below takes such an argument in `contents`, with the destination in `path`, and both are required. To stream the text as it is generated, the `write_file` tool carries `eager_input_streaming` as a top-level field rather than as part of `input_schema`. Clients unable to handle invalid JSON should omit it.

```json
{
  "name": "write_file",
  "description": "Write text to a file",
  "eager_input_streaming": true,
  "input_schema": {
    "type": "object",
    "properties": {
      "path": {"type": "string"},
      "contents": {"type": "string", "description": "Full file contents"}
    },
    "required": ["path", "contents"]
  }
}
```